A script that uses an organization-wide Claude API key for both Messages calls and Admin API calls cannot attach one identical set of headers to everything. Its Messages calls must carry a workspace ID (`wrkspc_...`), while the Admin API refuses the header that holds it, `anthropic-workspace-id`. The script should add that header only on requests outside the Admin API, such as this cURL call, and drop it from every Admin API request:

```bash
# Messages request with an organization-scoped key: workspace header included
curl https://api.anthropic.com/v1/messages \
  -H "Content-Type: application/json" \
  -H "x-api-key: $ANTHROPIC_API_KEY" \
  -H "anthropic-version: 2026-10-21" \
  -H "anthropic-workspace-id: wrkspc_..." \
  -d '{"model":"claude-opus-5-6","max_tokens":16000,"messages":[{"role":"user","content":"Hello"}]}'
```